**Shortening long transcript paths**

Aiko operates a property-management platform where each landlord gets an agent built on the Claude Agent SDK. Every landlord has a separate configuration folder, and the conversation logs inside sit under long paths that she finds awkward to work with.

The SDK writes session transcripts to the `projects/` directory under `CLAUDE_CONFIG_DIR` when that variable is set. Setting `CLAUDE_CODE_PROJECT_DIR_NAME` in the `env` option keeps the transcript paths under that directory short.

Two conditions apply: each config directory must serve one working directory, and the call must not pass a `SessionStore`, the adapter that mirrors transcripts to durable storage. Aiko gives each landlord one working directory and uses no store, so she qualifies. The variable requires TypeScript Agent SDK v0.3.234 or later, or Python Agent SDK v0.2.140 or later, so she checks her installed version first.